The Extend plugin, according to its Claude marketplace listing, pulls three kinds of content out of documents: fields, tables and line items. The listing also names four kinds of input that it pulls them from, which are PDFs, images, Office files and spreadsheets. This extraction is one of the document operations that Extend offers from chat.